Expect a window of up to an hour in which a Claude Platform workspace may still answer requests after you cut off its encryption key. When the window closes, requests to that workspace fail. The delay applies to both revoking and disabling a customer-managed key (CMEK), the key you hold in AWS KMS, Google Cloud KMS, or Azure Key Vault. This timeline assumes the CMEK has already taken effect on the workspace.